**Q: I just opened the Zoom plugin in anthropics/knowledge-work-plugins and the Zoom Phone scope names look like a code. How are they put together?**

The partner-built Zoom plugin keeps a granular OAuth scopes reference at `skills/oauth/references/granular-scopes.md`. It pairs each Zoom Phone API endpoint with the scopes listed for it. A scope is written as `phone:<action>:<resource>`, usually followed by an `:admin` or `:master` suffix. The action is one of `read`, `write`, `update` or `delete`. For example, `phone:update:group_policy:admin` combines the `update` action, the `group_policy` resource and the `:admin` suffix. In the Group Call Pickup, Groups, IVR, Inbound Blocked List and Line Keys groups, every endpoint appears with both an `:admin` variant and a `:master` variant.